An office manager at a veterinary clinic has finished a web page about puppy vaccinations. The publishing form asks for a page title, a short search summary and the ending of the web address, and he is unsure how long each should be.

These three fields are covered by the on-page SEO (search engine optimization) checklist in the `content-creation` skill of Anthropic's marketing plugin, part of the knowledge-work-plugins repository on GitHub. The checklist sets these targets:

- The title tag should be under 60 characters.
- The meta description, which is the short summary, should be under 160 characters and should compel the click.
- The URL slug, the ending of the address, should be short and descriptive.

All three should include the primary keyword, the one main search phrase chosen for the piece. The manager would pick that phrase first and then work it into each field within those limits.